**What exactly do I send back after running the tool?**

Q: I'm using extended thinking with tools on the Claude API in Python. Claude asked for a tool and I ran it. What goes in my next request besides the result?

A: The whole previous assistant turn goes in too, exactly as Claude returned it. That means every `thinking`, `redacted_thinking`, `text` and `tool_use` block, unmodified and in the original order, followed by a user turn holding the `tool_result`. In the Python SDK you can reuse `response.content` directly:

```python
messages = [
    {"role": "user", "content": question},
    {"role": "assistant", "content": response.content},
    {"role": "user", "content": [{
        "type": "tool_result",
        "tool_use_id": tool_block.id,
        "content": json.dumps(tool_result),
    }]},
]
```

Here `tool_block` is the `tool_use` block from the response. Avoid rebuilding the assistant turn with only the tool call, reordering its blocks, or editing any of them.